# Exercises: reading and editing `ant` CLI profiles

In the `ant` CLI for Claude Platform, a profile is a named configuration that holds a sign-in together with its organization and workspace. The exercises assume a signed-in profile called `other-ws`.

**Exercise 1.** Display the state of `other-ws`.

*Answer:* Name it with the `--profile` flag.

```bash
ant profile get --profile other-ws
```

**Exercise 2.** Identify the parts of this command.

```bash
ant profile set workspace_id wrkspc_01... --profile other-ws
```

*Answer:* `workspace_id` is the key, `wrkspc_01...` is a shortened workspace ID serving as the value, and `--profile other-ws` selects the profile. The command edits that single key.

**Exercise 3.** After the command in exercise 2, a developer runs `ant --profile other-ws models list`. Which workspace is the token scoped to?

*Answer:* The old one. The new target is saved in the profile config, but credentials issued before the edit are not rebound.

**Exercise 4.** Give the complete sequence that moves `other-ws` to the new workspace.

*Answer:* Set the key, then sign in again under the same profile to obtain a token for the new workspace.

```bash
ant profile set workspace_id wrkspc_01... --profile other-ws
ant auth login --profile other-ws
```

The sign-in also makes `other-ws` the active profile, the one used by commands that name no profile. Run `ant profile activate default` to switch back to `default`.

**Exercise 5.** The developer needs both workspaces regularly. Is repeating exercise 4 the only way?

*Answer:* No. A token from an interactive sign-in is scoped to one workspace at most, so sign in to each workspace under its own named profile. Select one per command with `--profile` or `ANTHROPIC_PROFILE`.